**Decision Guide: Logging a Settlement Event with `matter-update`**

The `matter-update` skill of the litigation-legal plugin (anthropics/claude-for-legal) contains a settlement-acceptance gate, a check that comes before an acceptance is recorded. These questions follow the instructions that the skill gives Claude.

**Is the event an acceptance?** The gate applies in three cases: the company is accepting a settlement offer, executing a settlement agreement, or authorizing acceptance in principle. Logging an offer or a counter does not require it.

**Who is the user?** For an acceptance, Claude is to read the `## Who's using this` section of `~/.claude/plugins/config/claude-for-legal/litigation-legal/CLAUDE.md`. If the role recorded there is Non-lawyer, Claude asks whether the user has reviewed the settlement with an attorney. The skill's wording explains why: acceptance "resolves claims, typically requires a release, and can affect insurance, tax, and related matters."

**Has an attorney reviewed it?** If yes, the update proceeds. If no, Claude is to generate a one-page brief for the user to bring to an attorney. It summarizes the matter, the proposed terms (dollar, structural, release scope, confidentiality, non-disparagement), the exposure at stake, the authority ladder status, what could go wrong, and what to ask the attorney before accepting.

**Does the user need to find a legal professional?** The skill calls the professional regulator's referral service the fastest starting point. It names the state bar in the US, the SRA or Bar Standards Board in England and Wales, the Law Society in Scotland, Northern Ireland, Ireland, Canada and Australia, or the equivalent in the user's jurisdiction.

**Was there an explicit yes?** Without one, Claude is told not to log the acceptance and not to flip the matter's `materiality` log field on the basis of acceptance.